**Q: Can I just copy someone's trigger values for clearing and compaction and ship?**

Treat borrowed values as a starting point only. On the Claude API, getting tool-result clearing (dropping old tool outputs), compaction (summarizing the conversation) and the memory tool (persistent notes) to divide the work usefully takes tuning, so plan to experiment against your own workload. Even the Claude Cookbook's March 20, 2026 demo, which set clearing's `trigger` to 200,000 input tokens and compaction's to 180,000 under the betas `context-management-2025-06-27` and `compact-2026-01-12`, chose those numbers for visibility, not for production. A simple test harness helps: run your agent under a handful of configurations, plot context size per turn side by side, and measure what matters to you, such as task quality, latency and token spend.